**I'm driving Claude Code from my phone through Remote Control, so my cloud environment's network settings apply, right?**

They don't. A Remote Control session doesn't run in a cloud environment at all. Remote Control connects the web and mobile interfaces to a Claude Code session that runs on your own machine, and that session uses your machine's network and your machine's files.

Cloud environments, the configurations that set network access, environment variables, network secrets, and a setup script, apply only to cloud sessions. The Claude mobile app and claude.ai/code can start cloud sessions too, which explains the mix-up. What matters is where the session runs: a cloud session runs in a cloud environment, while a Remote Control session runs on your computer.